Someone who works with the Claude API from a terminal and installs through Homebrew or the release downloads has no new install command to learn when moving to API version `2026-10-21`, since both routes are unchanged. What matters is the version number that ends up installed. The first release of the command-line tool that sends requests on `2026-10-21` is version 2.0.0 of the `ant` CLI.